The `review-responses/` prefix is where your team writes response files in the Case bucket used by Enterprise Frontier Safeguards (beta). Each file reports what your investigation of a Safety Case found, a Safety Case being Anthropic's request that you examine a set of messages. Anthropic checks this prefix on a schedule and doesn't react the moment a file lands. After writing `review-responses/<case_id>.json`, allow a day before expecting the Safety Case to close. In Google Cloud Storage the path is `<organization ID>/review-responses/<case_id>.json`.